While reviewing a colleague's offboarding script, a backend developer named Amara notices that one request carries a header with a date in it. She asks whether the line is mandatory or whether it was copied in out of habit.

The request in question calls Delete Workspace Member, the beta organization endpoint of the Claude API that removes a user from a workspace. The dated header is `anthropic-version`, a string, and for this endpoint it is optional. Anthropic's reference example does include it, with the value `2026-10-21`:

```bash
curl https://api.anthropic.com/v1/organizations/workspaces/$WORKSPACE_ID/members/$USER_ID \
    -X DELETE \
    -H 'anthropic-version: 2026-10-21' \
    -H "Authorization: Bearer $ANTHROPIC_API_KEY"
```

Amara's answer to her own question is that the header is accepted but not required here. She approves the script with `anthropic-version: 2026-10-21` left in, so that it matches the reference example.